Say an app's OpenID library supports ES256 but is configured for RS256, and it rejects ID tokens from the Sign in with Claude beta. Nothing on Anthropic's side needs to change here: the preferred fix is to set the library to ES256. A library setting only decides which tokens get accepted. Changing the algorithm Anthropic actually signs with is a separate action, done through **ID token signing algorithm** in the Claude Console.